**Q: Our brand team built a Claude project with our voice and tone guidelines. Can colleagues in other departments use it too, and does that depend on our plan?**

It does depend on the plan. Sharing projects with other members of your organization is available on Claude for Work plans, which means Team and Enterprise. On one of those plans, your brand team can share the project, and colleagues benefit from the same context, instructions and accumulated knowledge. A project is a workspace with its own knowledge base and instructions, so the guidelines stored there inform the chats people have inside it. That setup helps anyone at the company write like a marketer.